Build pipelines at a mobile banking-app studio sign in to self-hosted Claude Managed Agents with GitHub Actions tokens. The lead developer has always assumed that a valid token proves the caller is a colleague, and an upgrade from release 0.16.0 is next.

That assumption is wrong for providers such as GitHub Actions and Google, which use one `issuer_url` for all their customers. People outside the studio can get valid tokens from them, and the `roles` entries in the server's settings are the only thing keeping those people out.

For upgrades from 0.17.0 or earlier, change the provider's issuer entry so that it follows the rules for providers that other organizations share. A clean startup is no proof of safety. The new release refuses to start with some unsafe entries, but others go undetected. Make the change in the new release's files.